**`anthropic-version` header on Get RBAC Group**

`anthropic-version` is a request header accepted by the Claude API's Get RBAC Group endpoint, which retrieves an RBAC (role-based access control) Group by ID. The header's value is a string, and the header is optional for this endpoint. The example curl request includes it with the value `2026-10-21`:

```bash
-H 'anthropic-version: 2026-10-21'
```

Get RBAC Group is served at `GET /v1/organizations/rbac_groups/{rbac_group_id}` and is open to Claude Enterprise organizations only.